**Switching a Claude API key off temporarily**

An organization that wants an API key switched off for now, with the option of restoring it later, can do so with two beta calls in the Claude API. The first call shuts the key off, and it stays off until someone enables it:

```
POST /v1/organizations/api_keys/{api_key_id}/disable
```

The second call brings the disabled key back:

```
POST /v1/organizations/api_keys/{api_key_id}/enable
```

These operations are named Disable API Key and Enable API Key, respectively.